The Plugins API of the Claude API, which includes the Update Plugin Marketplace endpoint (`POST /v1/organizations/plugin_marketplaces/{marketplace_id}`), is available to Claude Enterprise organizations only. Two kinds of organization are excluded by name: Claude Platform (Claude Console) organizations, and organizations with HIPAA readiness enabled. For an eligible organization, Update Plugin Marketplace sets the default installation setting of one of its own plugin marketplaces.